**`/claude-api managed-agents-onboard` and its default permission policy**

`/claude-api managed-agents-onboard` received a new default in Claude Code 2.1.318 (November 4, 2026). It began giving a new agent's built-in tools the `auto` permission policy, labeled "Judge risky actions", and it did the same for the MCP tools of a quickstart template. This default matched the Claude Console.

```
/claude-api managed-agents-onboard
```

A user who doesn't want the `auto` policy opts out by saying "run without asking".